**Porting a Python listing script to Java. The Python one shows archived memory stores and mine doesn't. What did I miss?**

Most likely the flag that includes them. Listing the memory stores in a workspace (Claude Managed Agents, beta) excludes archived stores by default. A store becomes archived when you make it read-only with the archive operation. The Python script presumably sets `include_archived`:

```python
for memory_store in client.beta.memory_stores.list(include_archived=True):
    print(memory_store.id, memory_store.name, memory_store.archived_at)
```

The parameter's spelling depends on the SDK. In Java it is `includeArchived`, and PHP uses that same name. C# and Go call it `IncludeArchived`. Set it to `true` in your Java list call and the archived stores will come back alongside the active ones.